A language-learning chat app runs on Claude Fable 5.2 at `high` effort. The developer expected a quick question like "How do I say hello in Portuguese?" to get an instant reply, yet the model reasons before nearly every message.

Adaptive thinking is the feature that lets Claude judge how much reasoning a request calls for. With it on, two things increase the reasoning: a higher effort level and a more complex query. Claude is able to answer an easier query directly, but the frequency of such direct answers differs between models.

Claude Fable 5.2 and Claude Mythos 5.2 show this clearly. At `high` effort and above, both think ahead of almost every reply, so the app's behavior is expected for that model and setting. On Claude Fable 5.2, lowering the effort level is the recommended way to reduce thinking.